**Q: My USB cable slipped out while m5-onboard was flashing. I've heard the board can usually be recovered just by running the setup again. True?**

Usually, yes. The m5-onboard skill in Anthropic's cwc-makers plugin warns against unplugging an M5Stack device during FLASH, especially on native USB, because a mid-flash disconnect leaves the internal flash in an inconsistent state. The mask ROM, however, is in silicon and survives a corrupted flash as long as the USB PHY is intact.

The skill says the mask ROM is usually reachable afterwards, either by pressing BtnG0 alone on the back or by doing the full BtnG0+BtnRST sequence. Recovery is re-running `m5-onboard go`, which is idempotent: it re-enters download mode, re-flashes and re-pushes the apps. The skill also advises against opening the case.